**Plugin hooks on an SSH host**

Plugin hooks on the host are under administrator control for SSH remote sessions in Claude Desktop on third-party (3P). The host is the machine, reached over SSH, where the Claude Code engine runs while the interface stays in Claude Desktop. Hooks that run there run as the SSH user, and they may be able to use AWS, Azure or Google credentials that are already on the host. SSH remote sessions require Claude Desktop 1.40609.0 or later.